Halfway through giving a podcast transcription tool on Compute Engine access to the Claude API, a developer is stuck. She knows her Google service account's email address, but the setup also calls for a long number that she has never seen.

That number is the service account's numeric unique ID. Workload Identity Federation (WIF) exchanges Google-signed identity tokens for Claude API access tokens, and its federation rule, which lists the claims a token must carry, takes this ID as `claims.sub`. The gcloud CLI prints it:

```bash
gcloud iam service-accounts describe inference-worker@my-project.iam.gserviceaccount.com --format='value(uniqueId)'
```

She replaces the address with her own account's email and puts the output, a value shaped like `104892101234567890123`, in `claims.sub`, next to `claims.email`. The ID is worth pinning because Google never reuses it, even when a deleted account is recreated under the same email.